**512 entries and 16 MiB: how big an MCP skill can be**

Two numbers tell a server author what size of skill every conforming MCP host will accept. The first is 512, the count of entries in the skill's `resources` file list, and `SKILL.md` takes up one of them. The second is 16 MiB, or 16,777,216 bytes, reached by adding the `size` value of every entry in that list. These are the resources-per-skill limit and the total-file-size-per-skill limit set by SEP-2640, the Model Context Protocol Skills Extension proposal, created 2026-04-23 and now Final.